**How long did MCP sessions actually last in real clients, like ChatGPT or an IDE?**

That depended on the client. SEP-2567, the Model Context Protocol proposal created on 2026-03-11, surveyed what deployed clients were doing at that point. ChatGPT opened a new session for every individual tool call, and Claude.ai had behaved the same way until shortly before the proposal. Most desktop and IDE clients opened a single session when the application launched and held it for as long as the process ran. Web clients typically opened one each time the page loaded. So the same server could see a session lasting one call, one page view, or an entire app run. This spread was part of SEP-2567's case for removing sessions from MCP.